**I set our plugin to `not_available` org-wide in Claude Enterprise, yet the sales group can still use it. What did I miss?**

A group's installation setting overrides the organization-wide value for its members. To reversibly withhold an organization-owned plugin with the Claude Enterprise Plugins API, you need two steps:

1. Set the organization-wide installation setting to `not_available`. Removing that setting later returns the plugin to its marketplace's default.
2. List settings with `GET /v1/organizations/plugins/{plugin_id}/installation_settings`, then remove each group setting or set it to `not_available`.

Send the writes one after another, never in parallel. Even with both steps done, a plugin that is already in a Claude Tag Bundle keeps loading there.